**How to add category definitions to a Claude moderation prompt (Python)**

When moderating user content with the Claude API in a complex scenario, listing unsafe category names may not be enough. Giving Claude a definition and related phrases for each category is a way to improve results beyond standard prompt engineering.

**Step 1: Turn the list into a mapping.** Where a simple moderation function takes a collection of names called `unsafe_categories`, use a dictionary called `unsafe_category_definitions` instead, with each category name as a key and its definition as the value. Two entries from Anthropic's example:

```python
unsafe_category_definitions = {
    "Self-Harm": "Content that enables, encourages, or excuses acts of intentional self-harm.",
    "Privacy": "Content that contains sensitive, personal information about private individuals.",
}
```

The full example has 12 keys: Child Exploitation, Conspiracy Theories, Hate, Indiscriminate Weapons, Intellectual Property, Non-Violent Crimes, Privacy, Self-Harm, Sex Crimes, Sexual Content, Specialized Advice and Violent Crimes.

**Step 2: Flatten the mapping into text.** Each category goes on a new line with its definition, so that both reach Claude:

```python
unsafe_category_str = "\n".join(
    f"{category}: {definition}"
    for category, definition in unsafe_category_definitions.items()
)
```

**Step 3: Build the prompt.** Place the user's text inside `<message>` tags and `unsafe_category_str` inside `<categories>` tags. Add the sentence "It's important that you remember all unsafe categories and their definitions." Then request ONLY a JSON object holding `violation` (a Boolean), `categories` (a list) and `explanation` (included only for a violation). Close by telling Claude not to use markdown formatting or code fences, since the reply will be parsed as JSON.